"I allowed the whole site, so why is the home page blocked?" asks the developer of a museum audio-guide app. She listed `*.example.com`, and her agent reaches `images.example.com`, yet an HTTPS request to `example.com` comes back as a 403 naming that host.

In a Claude Managed Agents (beta) cloud environment with `limited` networking, `allowed_hosts` entries match strictly. The wildcard `*.example.com` covers every subdomain and leaves out `example.com` itself. Swapping it for the bare name would reverse the problem: `example.com` matches that one host only, so `www.example.com` would be refused. To reach the root domain and its subdomains, she lists both forms, shown here in the Python SDK:

```python
environment = client.beta.environments.create(
    name="audio-guide",
    config={
        "type": "cloud",
        "networking": {
            "type": "limited",
            "allowed_hosts": ["example.com", "*.example.com"],
        },
    },
)
```